Three bug reports land on Lucia's desk for an events platform built on the Zoom Video SDK for Web. One user is rejected the instant they try to enter, another has media that never changes state, and a third says things have been erratic since the last update.

The "Fast Decision Tree" in the Video SDK Web preflight runbook, part of the Zoom plugin for Claude, maps each symptom to a likely cause:

- Join fails immediately: an invalid or expired token, or a session field mismatch.
- Media state stuck: a listener binding/order issue, or a permission/device problem.
- Inconsistent behavior after update: a wrapper/native SDK version mismatch.

Lucia checks the token and session fields for the first report, listeners, permissions and devices for the second, and wrapper and native SDK versions for the third.